Filing a brief section with a court starts or joins a proceeding and carries Rule 11 / Rule 3.3 exposure, according to the drafting notes that accompany each draft. The tool that prepares such drafts never performs that step itself. That tool is brief-section-drafter, a skill in the litigation-legal plugin of Anthropic's claude-for-legal repository, and it states without exception that it will not file anything.